**The `--remote-control` flag**

`--remote-control` is a Claude Code command-line flag that turns Remote Control on for one session. It acts as the per-session override for the `remoteControlAtStartup` setting, which controls whether Remote Control connects automatically when each interactive session starts. The flag works even when that setting is `false`. If the separate `disableRemoteControl` setting is `true`, however, Claude Code refuses the flag.